Rosa runs operations at a small logistics company and is writing a short explainer for colleagues. She assumed that a language model can only work with what someone types into it, so she is puzzled that her developers' assistant runs tests and looks things up online.

Her developers use Claude Code, which works as an AI agent: software that interacts with its environment and performs actions to complete a defined goal. AI agents are not limited to the model alone. They can have access to tools, to external services, or even to other AI agents, all to help them reach their goals. Rosa can see this in Claude Code's own abilities, since it edits files, runs terminal commands and searches the web. Her explainer can list those three kinds of help for agents in general: tools, external services and other agents.